**Relative path rules for `plugin.json` component fields**

The relative path rules for a Claude Code plugin's `plugin.json` manifest apply to every path in its component fields (`commands`, `agents`, `hooks` and `mcpServers`). There are four:

1. A path must be relative; absolute paths are not allowed.
2. It must start with `./`, which means relative to the plugin root.
3. It cannot use `../` to reach a parent directory.
4. It must use forward slashes only, even on Windows.

Under these rules `"./commands"`, `"./src/commands"` and `"./configs/hooks.json"` are all valid.